Between 40% and 50% of the final equity research report comes straight from earlier work under Anthropic's initiating-coverage skill. That share is the Task 1 company research, 6,000-8,000 words known as Company 101 content, which is carried over in its entirety and word for word. The instruction to Claude to copy it this way is among the absolute requirements of Task 5, Report Assembly.